**Q: My teammate says we should just put `"alwaysLoad": true` on every MCP server in Claude Code so Claude never has to search for tools. Sounds sensible to me. Any downside?**

There is one: it costs context. Setting `"alwaysLoad": true` exempts a server from tool search, the Claude Code feature that defers MCP tools and loads them on demand. Every tool loaded upfront consumes context that would otherwise be available for your conversation, so applying the setting to all servers leaves less room for the actual work. The setting is intended for a small number of tools that Claude needs on every turn. Put it on the server that holds those tools, and let the other servers stay deferred so Claude discovers their tools when a task requires them.